**Q: Someone on my team claims "fast mode" is a free toggle that speeds up every Claude model. True?**

No, on both counts. Fast mode on the Claude API is billed at premium pricing, and it works only on supported models, so confirm that your model is on the supported list before planning around it.

What it gives you is higher output speed: up to 2.5x. Read "up to" as a ceiling, since 2.5x is the maximum gain and isn't promised for every request.

Fast mode belongs in the discussion when you weigh how quickly the model must respond in your application. Because it carries a premium price, check it against your development and production budgets too.